**Q: My user's GitHub token is stored in a Managed Agents vault. How do I start a session that actually uses it? Python.**

Create an environment, then pass the vault's ID in `vault_ids` on `sessions.create`. A vault is a per-user container of credentials in Claude Managed Agents. Here `agent` and `vault` are the objects you created earlier with the Anthropic Python SDK's `client.beta` calls:

```python
env = client.beta.environments.create(
    name="cookbook-operate-env",
    config={"type": "cloud", "networking": {"type": "unrestricted"}},
)
session = client.beta.sessions.create(
    environment_id=env.id,
    agent={"type": "agent", "id": agent.id, "version": agent.version},
    vault_ids=[vault.id],
    title="Operate demo",
)
```

The session references the agent by ID and version. On every tool call the API looks up the credential matching the MCP server URL, so the token is never passed on the request and the agent never sees it.